Denying a prompt doesn't stop the Claude product from storing it. Each product applies its own data retention rules to prompts and responses regardless of whether hooks are enabled, which is why a user on claude.ai still has a blocked message in the conversation. What holds no separate copy of that content is the layer that asked the Claude Enterprise organization's AI security server for the verdict. That layer, the Inference hooks system, records only its configuration and activity metadata such as request identifiers, timestamps and verdicts.